**Reaching a Taktile workspace from Claude**

An operations lead at a payments company already uses Claude for much of his working day. His team's automated decisions live in Taktile, a decision platform for financial services, and he wonders whether he can work on them from within Claude.

The Taktile plugin in the Claude marketplace is meant for this. It is a connector, and its listing says it "brings your Taktile workspace into Claude." The listing sums up its purpose in one line: "Build, test, and explain automated decisions in Taktile."

To get it, he opens the listing at claude.com/marketplace/plugins/taktile and uses the "Add to Claude" link, which opens in a new tab. The decisions remain Taktile decisions, and the connector gives him a way to build them, test them and explain them while working in Claude.